**Briefing: the AWS Context plugin**

AWS Context is a plugin in the Claude marketplace, where its page is claude.com/marketplace/plugins/aws-context. The listing credits Amazon Web Services as the maker and shows the label "Anthropic verified" beside the description.

**Purpose.** According to the listing, the plugin grounds coding agents in an organization's knowledge. The agents it serves are coding agents, and the knowledge it brings to them is the organization's own. The description addresses that organization directly, speaking of "your organization's knowledge."

**Capabilities.** The listing names three things that can be done with AWS Context. Two of them involve what it calls the "agent context graph," which it also treats as belonging to the organization.

1. Retrieve from the agent context graph.
2. Correct or extend that graph.
3. Record sessions.

The first capability takes information out of the graph. The second works in the other direction, since it changes the graph, either by fixing what is already there or by adding to it. The third concerns sessions.

**Summary for a colleague.** Amazon Web Services makes AWS Context, the Claude marketplace lists it as "Anthropic verified," and its stated job is to ground coding agents in what an organization knows through retrieval, correction or extension of an agent context graph, and session recording.